Priya runs marketing for a chain of climbing gyms, and her owner wants to know by Friday which ad channels earned their keep last quarter and where the money should go next. She has the numbers but no clear ranking and no plan.

Claude fits this job. Claude Academy lists it as the "Analyze campaign performance" use case, a marketing task estimated at about 10 minutes in Claude. Priya gives Claude her campaign data and asks two things: which channels performed best and worst, and how the budget should be reallocated for the coming quarter. Claude reviews the data, identifies the top and bottom performers, and returns specific reallocation recommendations that she can bring to the Friday meeting instead of a pile of raw figures.